**Q: My top reranked document always has `relevance_score` 100. Does that mean Claude is 100% confident in it?**

No. In the Claude Cookbook guide "Retrieval augmented generation" (July 2, 2024), `relevance_score` is computed by the Python function `rerank_results` from rank position, and Claude does not output it. Claude returns only document indices in order of relevance. The code then assigns descending scores of `100 - i`, where `i` is the zero-based position in the reranked list:

```python
for i, result in enumerate(reranked_results):
    result["relevance_score"] = (
        100 - i
    )  # Highest score is 100, decreasing by 1 for each rank
```

The top document scores 100 and each lower rank scores 1 less, so three reranked documents get 100, 99 and 98.